**Code written = feature complete?**

Not in the multisession software development pattern for Claude's memory tool. In that pattern, an agent tracks a project across sessions with memory files, including a progress log and a feature checklist. The key principle has two parts: work on one feature at a time, and mark a feature complete only after end-to-end verification confirms that it works.

Say the agent has finished writing an export function but hasn't yet run an export from start to finish. That feature stays open.

The rule exists because each new session restores project state by reading the memory files. Requiring verification first keeps the progress log accurate from one session to the next.